A QA analyst wants to inspect what an agent has written down for itself, trace where each note came from, and see whether the notes change the next run.

In Part 3 of Anthropic's Ship Your First Managed Agent workshop, the agent gets a read-write memory store that serves as its notebook. After the incident has been run in a new session, the dashboard's **Memory** page shows the notes the agent wrote, with a version history showing which session wrote them.

He then starts one more session with the same three on-call pages. The commander agent begins from its own notes, and the outcome varies. Sometimes it answers straight from the notes in under a minute. Other times it sends the investigator agents back out to re-check what the notes say.